**Q: I always took the Messages API for a one-shot "send prompt, get text" endpoint. Would I need something else for chat, tools, or bulk jobs?**

Single requests are only one of its uses. The Messages API is Anthropic's primary surface for building with Claude, and it also handles:

- streaming chat
- tool use
- structured outputs
- prompt caching
- batch processing
- custom agent loops

A streaming chat interface, an offline bulk job, and an agent whose loop you write yourself all fit on the Messages API. The other surface, Claude Managed Agents (beta), serves a different case: stateful agents managed on the server, with tool execution hosted by Anthropic.